# Worked Example: An NOL Carryforward Over Three Years

The 3-statement-model skill in Anthropic's model-builder plugin (`anthropics/financial-services`) models a net operating loss (NOL) with the schedule in its `formulas.md` reference. The company below and its 25% tax rate are illustrative; EBT means pre-tax income.

The schedule runs Ending NOL = Beginning NOL + NOL Generated − NOL Utilized. A new business starts at 0, and the balance can grow only through realized losses, never by assumption. The deferred tax asset (DTA) equals Ending NOL Balance × Tax Rate, and ΔDTA is the current DTA minus the prior one.

**Year 1, EBT of −500.** Because EBT is negative, NOL Generated is ABS(EBT), or 500. NOL utilized and taxable income are both 0, so no tax is due. Ending NOL is 500 and the DTA is 125. The 125 increase counts as a non-cash benefit on the cash flow statement.

**Year 2, EBT of 400.** With positive EBT, these rules apply:

```
NOL Available = Beginning NOL Balance
Utilization Limit = EBT × 80%  (post-2017 federal limit)
NOL Utilized = MIN(NOL Available, Utilization Limit)
Taxable Income = EBT - NOL Utilized
```

The limit is 320, less than the 500 available, so 320 is used. Taxable income is 80 and tax is 20. Ending NOL falls to 180 and the DTA to 45, a decrease of 80 treated as a non-cash expense.

**Year 3, EBT of 600.** The cap is 480, but only 180 remains. Taxable income is 420, tax is 105, and both NOL and DTA reach 0.

In each year Taxes Payable = MAX(0, Taxable Income × Tax Rate). Taxes cannot go negative; a loss creates an NOL asset instead.